**A helper that meant to add a field and erased the prompt**

To keep experiments tidy, an engineer on a wedding-speech writer created a helper that attaches trial fields to Claude calls through the last argument:

```typescript
// Sends a body without model or messages
await client.messages.create(params, { body: { baz: "undocumented option" } });
```

He expected `baz` to join the contents of `params`. In the Anthropic TypeScript SDK, however, the `body` request option is a substitute for the entire request body. On `client.messages.create()`, using it drops `model` and `messages`.

To send an undocumented field alongside the normal ones, write it among the parameters and silence the compiler for that line. The SDK doesn't check the request against its type at runtime:

```typescript
await client.messages.create({
  max_tokens: 1024,
  messages: [{ role: "user", content: "Hello, Claude" }],
  model: "claude-opus-5-6",
  // @ts-expect-error baz is not yet public
  baz: "undocumented option"
});
```